**Decision guide: picking an activity type for a question**

The Claude API's compliance activity feed, `GET /v1/compliance/activities`, accepts an `activity_types[]` query parameter that filters by type. It cannot be combined with `exclude_activity_types[]`. The questions below each lead to a type or a pair of types.

**Did someone contest a ban on the organization?** Choose `org_ban_appeal_submitted`. The `OrgBanAppealSubmitted` object records that a member asked Anthropic to review a ban on the organization. It records the request, and it has no field for a decision.

**Was a bulk deletion started?** Choose `org_bulk_delete_initiated`. The `OrgBulkDeleteInitiated` object marks that organization bulk deletion was initiated.

**Which workspace, role or cloud account gained or lost a capability grant?** Request both `org_capability_grant_added` and `org_capability_grant_removed`. They cover grants on a workspace, a role, or a cloud account linked in the Verification Portal. In each, `grant_type` is a string naming the type of grant, while `principal_id` and `principal_type` identify the principal affected.

**Did the notes from a meeting go out?** Choose `meeting_notes_distributed`, which concerns notes taken by the Claude Meetings assistant. The activity covers notes distributed after the meeting as well as notes that could not be distributed, so read `outcome`: `sent`, `not_sent`, `failed` or `unspecified`.

**When did an external guest enter or leave a member's trusted list?** Request `meeting_trusted_guest_added` for additions to a member's list of trusted guests for meetings and `meeting_trusted_guest_removed` for removals. Group the results by `trusted_guest_id`, for example "mttg_01HX...", which stays the same across all records of that guest in the organization.